**Versions saved in claude.ai on a pinned plugin: three cases**

A version saved in claude.ai by an administrator, on a pinned organization-owned Claude Enterprise plugin, is handled as follows:

- Pin last set through the Plugins API: stored, not served until chosen.
- Pin last set in claude.ai, with the newest version before the save being the served or a waiting version (one held for its content scan): might be served without anyone choosing it, and `served_version_pinned` stays `true`.
- Pin last set in claude.ai, with some other newest version, such as your unserved upload: stored, not served until chosen.